A market-research startup runs analyst agents on a self-hosted Claude Managed Agents server. The agents need the web, and the lead developer wants every lookup phrase and every page address handled by systems that the startup runs itself.

The built-in `web_search` and `web_fetch` tools don't match that goal. The inference provider runs each search and fetch, and queries go to the search service that the provider uses. When search queries and URLs must stay under your control, the right route on self-hosted Claude Managed Agents is to give agents web access through your own MCP server instead. The developer therefore leaves the two built-in web tools off, which is their default state on a self-hosted server, and has the analyst agents reach the web through the startup's own MCP server.